**Background execution of tools with async tools enabled**

Async tools, the Claude Managed Agents setting that lets an agent continue while its calls run, change how a client should execute slow tools. The client runs them in the background, so that the loop reading the session's event stream keeps reading. Because calls can run at the same time, anything that the tools share has to be guarded against concurrent use.